`response.stop_sequence` in the Python SDK for the Claude Messages API holds the custom string that ended generation. You supply the candidate strings in the request's `stop_sequences` parameter, and when Claude hits one, `response.stop_reason` equals `"stop_sequence"`.

```python
response = client.messages.create(
    model="claude-opus-5-6",
    max_tokens=1024,
    stop_sequences=["END", "STOP"],
    messages=[{"role": "user", "content": "Generate text until you say END"}],
)

if response.stop_reason == "stop_sequence":
    print(f"Stopped at sequence: {response.stop_sequence}")
```

With this list, the printed value is either `END` or `STOP`.